**Avoiding credential setup during a workshop**

The top cause of a derailed workshop is half the room still setting up credentials for an outside service such as Salesforce. To remove that risk, the Python Claude Agent SDK workshop (`anthropics/agent-sdk-workshop`) asks for no third-party keys and reaches nothing over the network except the Claude API. Its tools read static JSON files stored in the repository instead. That mock data is scaffolding: a production agent would replace it with real integrations while keeping the `@tool` contract unchanged.